**Our CI has no Anthropic API key, and I'd rather not write a fake HTTP server. Can my Rust tests get canned Claude replies some other way?**

They can, through the mock included in the Anthropic Rust SDK (beta). It's behind the `test-util` feature, which you enable as a dev-dependency:

```bash
cargo add --dev anthropic --features test-util
```

In a test, create the mock, queue the reply you want, and take a client from it:

```rust
let api = anthropic::transport::mock::MockHttpClient::new();
api.push_message(Message::mock("Hi"));
let client = api.client();
```

Pass that `client` to the code under test in place of the one you'd normally build with `Client::from_env()`.